Getting instant quotes and monitoring shipments faster, with less friction, is the benefit that one Claude marketplace listing promises to freight forwarders. The same listing says users can bring their CargoMart operations into a conversation with Claude. The product making these claims describes itself as an AI-powered freight agent, and it is listed under the name CargoAi.